**Q: I added OpenTelemetry to my Python app that calls Claude, but my first few requests never show up as spans. Does it matter where I put the setup code?**

Order matters. A tracer provider, the OpenTelemetry object that creates spans and passes them to processors and exporters, has to be registered before the first Anthropic Python SDK call that you want traced. Registration is one call, `trace.set_tracer_provider(provider)`, and `trace` comes from the `opentelemetry` package. Check whether your early requests run before that line, and move it ahead of them if they do.

```python
from anthropic import Anthropic
from opentelemetry import trace
from opentelemetry.sdk.trace import TracerProvider

provider = TracerProvider()
# add your span processor here
trace.set_tracer_provider(provider)

client = Anthropic()  # make traced calls after this point
```